The `managed_agents` folder of the GitHub repository `anthropics/claude-cookbooks` contains the Claude Managed Agents cookbooks. These are tutorials that show Claude Managed Agents, Anthropic's hosted runtime for stateful, tool-using agents, end to end. The collection includes applied cookbooks, such as a data analyst agent and an on-call incident responder, along with guided tutorials that teach the Managed Agents API surface through realistic workflows.